# How Spotify planned to trace a pull request to user value

Spotify had clear output metrics for its AI tooling, according to Niklas Gustavsson, its Chief Architect and VP of Engineering. In an "Office Hours with Boris Cherny" interview he reported a 75% plus improvement in pull request (PR) frequency that was directly attributable to AI tooling, and said he thought 73% of PRs were by then attributed as AI-authored. What Spotify wanted next was to connect such numbers to user value and revenue.

## The chain of attribution

Gustavsson described the method as an idea that Spotify was still building out.

1. Start from the deliverables that engineers produce, namely PRs and deployments.
2. Connect each deliverable to a "work item", Spotify's term for planned work.
3. Connect the work item to its A/B tests and rollouts.
4. Attribute backward from those results, to say how a particular PR contributed to user value.

## Why more precision was needed

Early discussions of return on investment (ROI) had been fairly easy, Gustavsson said, because the improvements were so large. As maturity grew and costs improved, expectations for the precision of ROI estimates rose too, and that was the reason Spotify was trying to improve its measurement.

Boris Cherny, creator of Claude Code at Anthropic, described the same shift. A big win in developer productivity used to be a few percentage points, he recalled, while people were now seeing improvements of many dozens or hundreds of percentage points. In his view the question has two parts, the productivity gain and what it costs to obtain, so teams want to work out how many tokens and hours went in and what productive output came out.